Who do you ask when your company would like to operate its own Claude Managed Agents server? Get in touch with your Anthropic account team, which is the route for requesting access to the self-hosted version. Your Claude Console organization may have access already; in that case, sign in to the Claude Console and change over to the organization that has it.